**Q: After bumping the Anthropic Java SDK, my import of `com.anthropic.models.beta.messages.BetaSkill` won't resolve. My IDE offers another `BetaSkill`. Is that the same thing in a new package?**

It is a different class. Version 2.59.0 (2026-08-27) renamed the beta Messages class, which is the container skill reference with `skillId()`, `type()` and `version()`, to `BetaContainerSkill`. That is the replacement for your old import.

The name `BetaSkill` was reassigned in that release to the Skill object, `com.anthropic.models.beta.skills.BetaSkill`, which the beta Skills service (`client.beta().skills()`) returns from `create`, `retrieve` and `list`. It replaced `SkillCreateResponse`, `SkillRetrieveResponse` and `SkillListResponse`.

Use `BetaContainerSkill` for a container's reference to a skill in beta Messages, and `BetaSkill` for the Skill object itself.